**Half our teams reach Claude through Microsoft Foundry and the rest through Google Cloud. Who gets multilingual support, and through which APIs?**

Both groups get it, and its status is stable on every platform below. The platforms differ in which APIs list it.

Messages API and Managed Agents:
- Claude API
- Claude Platform on AWS
- Claude Models on Google Cloud (Anthropic managed)

Messages API:
- Amazon Bedrock
- Amazon Bedrock (bedrock-runtime)
- Claude Models on Google Cloud (Google managed)
- Microsoft Foundry

Your Foundry teams therefore have multilingual support through the Messages API on all models. For the Google Cloud teams, check which offering they use: the Anthropic-managed one lists both APIs, while the Google-managed one lists the Messages API.